**Interference with the use and enjoyment of land**

When a plaintiff complains of interference with the use and enjoyment of land, the baseline drawn from Restatement (Second) of Torts § 821D asks four questions. Does the plaintiff have an interest in that use and enjoyment? Was the interference substantial and unreasonable? Did the defendant's conduct, whether intentional or negligent, cause it? Are there damages? Anthropic's claude-for-legal repository records these as the private nuisance template of its claim-chart skill, to be confirmed against the jurisdiction's own law before mapping.